The `openshell` CLI lets you inspect NVIDIA OpenShell policies on the host that runs sandboxes for Claude Managed Agents. With `$sandbox` holding a sandbox's name:

```sh
openshell policy --help
openshell sandbox get "$sandbox" --policy-only
openshell policy list "$sandbox"
```

The first command lists the policy subcommands: set, update, get, list and delete. The second prints the policy that the sandbox has now. The third shows its revisions and whether each one loaded.